**Q: During an outage my Claude Code CLI quit right at launch, although it has our settings cached. I thought it always fell back to the cache?**

It doesn't always. Normally, when the API is unavailable, Claude Code applies unexpired cached server-managed settings (your Team or Enterprise organization's centrally delivered policy), with some exceptions. Two conditions remove that fallback. One is having `forceRemoteSettingsRefresh: true` set. The other is signing in through a Claude apps gateway, a self-hosted gateway that delivers managed settings in place of `api.anthropic.com`. Under either one, the CLI exits at startup when the API is unavailable, whether or not a cached copy exists. The `claude auth` subcommands are the exception and aren't stopped this way.